**CA fingerprint check on a Claude Enterprise MCP tunnel**

The CA fingerprint check looks at the fingerprint of the certificate authority (CA) of each install of an MCP tunnel in Claude Enterprise. Its outcome can trigger the compromise response. Once every install's fingerprint has been checked, a CA or a token on the tunnel that nobody can account for means that the tunnel is treated as compromised, so it is shut down and replaced.